For an internal developer portal, Jonah is sketching how to label the Model Context Protocol (MCP) libraries his company allows. His drafts include a score out of 100, a cloud of tags such as "maintained" and "documented", and leaving teams to decide case by case.

SEP-1730, the MCP SDK tiering proposal created on 2025-10-29, considered similar ideas and rejected each one:

- Percentage-based scoring was judged too granular and unable to capture qualitative aspects like support.
- A properties-based system was rejected because multiple overlapping properties could confuse users.
- Having no formal system was rejected because the ad-hoc approach creates uncertainty for users.

The proposal settled on three tiers: fully supported, committed to full support, and experimental. Jonah can show that tier on his portal. Conformance percentages still feed into the tier. SEP-1730 is Final and historical, so the current specification is authoritative.